Farid's Python service retries every rejected Claude request in the same way, and he suspects that some rejections concern payment arrangements and deserve separate handling.

Version 2.10.0 of the Anthropic Python SDK, released on 2026-11-17, added several billing items. It added the `contract_spend_limit_reached` error code to messages, the `user_profile_billing_not_authorized` error code, and error codes for linked billing refusals. It also added support for the `billing_policy` request parameter, which was in beta in that release. On 2.10.0 or later, Farid can compare the `error_code` field of a caught `APIStatusError` (a field added in 2.5.0) with these codes and route matches away from his retry loop:

```python
BILLING_CODES = {
    "contract_spend_limit_reached",
    "user_profile_billing_not_authorized",
}
```